Custom scheme completion and claude.ai connectors are served by a `redirectUri` option on the SDK's `mcp_authenticate`. Vertex AI users can rely on Workload Identity Federation based on X.509 certificates, also described as mTLS ADC. Non-interactive sessions, run through `claude -p` or the SDK, honor `CLAUDE_CODE_FORK_SUBAGENT=1`. These three capabilities were all delivered in Claude Code 2.1.121.